An updated computer that couldn't start or reach a Code session on an SSH host in early December 2026 might have been meeting outdated host software. Where administrators installed Claude Code and the SSH helper on hosts themselves, or served them from their own mirror, two additions were needed ahead of the update: SSH helper 3754268ff2b79cd48061380c856bf0e0153061f7 and Claude Code 2.1.335. That requirement came with Claude Desktop v18.35363.2, dated 2026-12-04, which bundled the same Claude Code version. The earlier 18.35363.0 build used identical versions of both.